`AnthropicBedrock` and `AsyncAnthropicBedrock`, the Bedrock clients in the `anthropic` Python SDK 1.x, resolve their AWS region in a fixed order:

1. The `aws_region=` argument.
2. The `AWS_REGION` / `AWS_DEFAULT_REGION` environment variables.
3. The region configured for the boto3 session or for `aws_profile`.

If none of these supplies a region, construction raises `ValueError`. A region passed as an argument takes precedence over everything below it in the list.